Defining tools for Claude and executing them are jobs that would otherwise fall on the developer's own server. Both can be moved to specialized servers that wrap an outside service; for GitHub, someone else builds a server containing all the necessary tools and functions. This transfer of definition and execution is what the Model Context Protocol (MCP) accomplishes, and the servers that take over the work are MCP Servers.